The owner of a small candle company knows what he wants from advertising: more units sold, with costs held in check. What stops him is the dashboard work of turning that goal into properly organized campaigns.

Adspirer Retail Media Ads, a Claude marketplace plugin for Amazon Ads and Walmart Connect, lets him create campaigns through conversation instead of dashboards. He states an objective in plain words. The listing's own example is "grow units sold while holding ACoS under 20%", where ACoS is one of the advertising metrics the plugin reports. The plugin turns such an objective into campaigns of three ad types: Sponsored Products, Sponsored Brands and Sponsored Display. After setup it keeps optimizing those campaigns, with his sign-off.